An event planner sends two links to a venue manager who has no Claude account. One opens immediately, and the other, a doc, doesn't. Both results are normal for Claude artifacts shared by link, which is possible on Team and Enterprise plans when External sharing is on or has been allowed for that artifact.

Anyone with the link can open the artifact, and most need no Claude account or sign-in. There are three exceptions. Docs and sheets open only for people signed in to Claude, and those people can only view them. Legacy artifacts shared from a chat also require a Claude account. Some other artifacts display part or all of their content only after the visitor signs in. To read the doc, the venue manager has to sign in to Claude.